Anthropic's Safety Cases API, currently in beta, belongs to the Compliance API and gives an organization's software HTTP access to Safety Cases. A Safety Case is something Anthropic sends to an organization for review, and the clock is short: the team gets 7 calendar days in total for noticing, investigating, and answering it. Through the API, a tool the organization runs can discover every new case, read the messages that were flagged in it, and submit the team's reply.